**`--max-budget-usd` and `CLAUDE_CODE_EXIT_AFTER_STOP_DELAY` in Claude Code**

`--max-budget-usd` is a flag that Claude Code added for the SDK in version 2.0.28 on October 27, 2025. `CLAUDE_CODE_EXIT_AFTER_STOP_DELAY` is an environment variable that followed in version 2.0.35 on November 6, 2025. The variable makes SDK mode exit automatically after a specified idle duration, which is useful for automated workflows and scripts.